`max_tokens` caps thinking and reply together on Claude Sonnet 5.5, since thinking counts toward it even when its content isn't returned. For reasoning tasks answered with structured outputs (JSON matching your schema), set it large enough to hold the model's thinking plus the JSON. Keep it no higher than you would accept spending on one attempt, because at `low` and `medium` effort Claude Sonnet 5.5 occasionally thinks until it reaches the limit. A response that stops there should be treated as failed and retried.